**The interim API key in Defense Access for Individuals**

Defense Access for Individuals, part of Anthropic's Cyber Verification Program (CVP), permits one API key until the Cutoff Date of December 15, 2026. The key is allowed only if it is stored in a password manager or local secrets store, never shared or placed in source code, and replaced at least every 7 days. Anthropic may limit the lifetime of API keys under the grant to 7 days and may disable API keys from the Cutoff Date.